Six months of prompt tuning have left a fantasy-sports recap writer in good shape on a current-generation Claude model. The owner simply wants a smaller invoice and proposes lowering effort one notch at a time until the eval score drops below the minimum.

That is steady-state tuning, one of two cases in which entering a cost search from the bottom is defensible. It applies because the model is current and the prompt is tuned. One addition is mandatory: a single probe of the next model tier up at low effort. A sweep that finds acceptable quality at a high cost has no reason to escalate, so without the probe it never tests a configuration that might be both cheaper and better. Measured cost bands of adjacent tiers overlap, which makes tier order an unreliable guide to cost order.